**List Federation Issuers (Claude API)**

List Federation Issuers is an organization-level endpoint of the Claude API, called as `GET /v1/organizations/federation_issuers`. It returns the federation issuers in your organization, each one as a `FederationIssuer` object. The call needs an OAuth access token with the `org:admin` scope, and Admin API keys are not accepted. Archived issuers are left out of the listing unless the request sets `include_archived=true`.

```
GET https://api.anthropic.com/v1/organizations/federation_issuers
```